Zero data retention (ZDR) eligibility covers thinking across tool calls on Claude Platform, the pattern in which Claude reasons between the calls of a tool loop. Anthropic's inventory agent tutorial, "Build an agent that thinks across tool calls," marks the feature as eligible. The eligibility comes with one qualification: restrictions apply to Covered Models, so it is not unconditional for every model that supports the feature.